Moving a Claude token counting request (beta) from Amazon Bedrock to the Google managed endpoint on Google Cloud changes how the model is spelled. Bedrock's request identifies the model as `anthropic.claude-opus-5-5`. The body sent to `count-tokens:rawPredict` on `aiplatform.googleapis.com` leaves off the `anthropic.` part:

```json
{
  "anthropic_version": "2026-10-21",
  "model": "claude-opus-5-5",
  "messages": [{"content": "Hello, world", "role": "user"}]
}
```

On Google Cloud (Google managed), the `model` value is the plain ID `claude-opus-5-5`.